Anthropic's Helm chart on Kubernetes is the first of three ways to give every self-hosted Claude Managed Agents (beta) session a sandbox of its own. Its dispatcher claims work and starts one pod per session on your cluster, though those pods don't support custom tools. The second way is a spawn script: the `ant` CLI claims work, then calls your script, which can launch a sandbox on any platform. With the third, the SDK poller, your code handles both the claiming and the launch.